**For key creation on Claude Platform, which role counts: the workspace one or the organization one?**

Both count, for different keys. The workspace role covers keys in that workspace: Workspace Limited Developers, Workspace Developers and Workspace Admins can create personal keys and legacy workspace keys there. The Claude Code workspace is an exception, since Claude Code mints a per-user key in it at sign-in and you can't create keys in it manually from the Claude Console.

The organization role decides three other cases: service account keys, keys for the default workspace, and keys scoped to the organization. If a member can't create one of those three, look at their organization role, because that is what determines it.